When Claude Code traffic reaches Amazon Bedrock through Claude apps gateway, AWS sees the whole spend under one IAM principal by default. Every request carries the gateway's own signature, from its ECS task role or its EKS IRSA role, whoever the developer was. An organization that wants AWS billing data broken down has two options that combine. For a per-developer split, configure `assume_role` on the Bedrock upstream. For a per-team split, use Bedrock application inference profiles.